To keep finished jobs off a status screen, a solar-installation scheduler stores its own "hidden" flag for every memory reorganization that its agent has run.

Claude Managed Agents dreams (research preview on the Claude API), the asynchronous jobs that rebuild a memory store from past sessions, already support this through archiving. In the Python SDK:

```python
client.beta.dreams.archive(dream.id)
```

The dream must be in a terminal state, meaning `completed`, `failed` or `canceled`; a `pending` or `running` dream returns 400. The call sets `archived_at` and leaves `status` unchanged, so a failed dream still reads `failed`. Default list responses exclude the dream from then on, but it remains readable by ID. Archiving it a second time is an idempotent no-op.

One difference from the home-made flag matters: there is no unarchive operation, so the change cannot be toggled back.